# Worked example: an administrator rolls out an internal Claude plugin

Priya administers claude.ai and Claude Code for a company on an Enterprise plan. Her engineers built a plugin and listed it in a marketplace, which is a Git repository whose `.claude-plugin/marketplace.json` names the plugins it offers.

She begins on claude.ai. Her organization settings list **Policy** as its own page, so she works from **Plugins**; in the other layout she would open **Organization settings > Plugins & skills**. She adds the repository and then chooses an availability for the plugin, picking **Installed by default** from options that also include **Required**. The plugin remains private to her organization.

The sales lead asks whether his team needs accounts on the company's Git host. They don't. Organization sync reads the repository through the organization's GitHub or GitLab connection, so members need no repository access of their own.

Next come the developers whose Claude Code sessions don't sync from claude.ai. Priya can deliver managed settings as server-managed settings, as an MDM policy or as a `managed-settings.json` file, and she picks the file. Two keys matter: `extraKnownMarketplaces` registers the company marketplace, and `enabledPlugins` installs plugins from it.

One developer, Tomas, receives the managed settings and also signs in to Claude Code with his claude.ai account, so the plugin reaches him twice. Claude Code reports his synced copy as not loaded. Priya leaves it alone: Claude Code loads a single plugin for each name, and the managed settings copy is the one running.